**Briefing for owners: what stays private and who decides to send**

*Subject.* This briefing covers the review message defined by the output template of the proposal-builder skill, part of Anthropic's Small Business plugin in the repository anthropics/knowledge-work-plugins.

*Purpose of the review.* The template assumes that you check the price and the scope before a proposal goes out. It tells Claude to build the review around those two things and "then get out of the way."

*What your customer does not see.* All text above the attached DOCX and PDF is addressed to you alone. That includes the risk section, headed "Worth knowing before you send", which never appears in the customer document. Claude is told to keep this section honest and separate. An encouraging, softened version would, by the template's reasoning, remove the only reason for having it.

*What a strong risk note looks like.* In the template's made-up example, a customer recalled on a call paying "around 8 last time", a price that had covered two units, while the new quote was USD 18,650 for five. The review recommends explaining the difference in the cover note. The template points out that this note came from the transcript and not from the pricing, that no template would have surfaced it, and that such notes win jobs.

*How the review ends.* You get one send question, a single yes-or-change rather than a checklist of options. The example's version is: "Send to Dana for signature via DocuSign, or do you want to change anything first?" Claude is instructed never to send without your explicit yes, because a priced document commits your money, your calendar and your reputation.